Marcus, a platform engineer, wants Claude Code to reach beyond the files in his repository: to query the database, look up library docs, drive a browser for tests, and work with the team's issue tracker and cloud account. He asks which kind of automation covers all that.

The decision framework in the claude-automation-recommender skill, from the claude-code-setup plugin, assigns these needs to MCP servers, which the skill describes as external tool integrations. It lists five situations for recommending one:

1. External service integration is needed, such as databases or APIs.
2. Documentation lookup for libraries and SDKs.
3. Browser automation or testing.
4. Team tool integration, with GitHub, Linear and Slack as examples.
5. Cloud infrastructure management.

Every item on Marcus's list falls under one of these five, so the skill would steer him toward MCP servers.